**Hi! Our team reaches Claude through Google Cloud, the Anthropic-managed option. Can we list our organization's rate limits there, and which URL and token do we use?**

You can. On Google Cloud (Anthropic managed), the beta List Organization Rate Limits call goes through `claude.googleapis.com`, with your project in the URL and a `gcloud` application-default access token as the bearer token:

```bash
curl https://claude.googleapis.com/v1/projects/$ANTHROPIC_GOOGLE_CLOUD_PROJECT/locations/global/claudeOrganization/invoke/v1/organizations/rate_limits \
    -H 'anthropic-version: 2026-10-21' \
    -H "Authorization: Bearer $(gcloud auth application-default print-access-token)"
```

Set `ANTHROPIC_GOOGLE_CLOUD_PROJECT` to your Google Cloud project first. The location segment is `global`, and the API path `/v1/organizations/rate_limits` follows `claudeOrganization/invoke`.